Suppose a developer already knows which online report and which product page Claude should work from, and wants their complete content pulled in. Retrieving everything from specified webpages and PDF documents is the purpose for which Anthropic introduced the web fetch tool. That Claude Platform tool was released with beta status, and its launch date was September 10, 2025.